# How to stop every copied plugin hook on one SSH host (Claude Desktop remote sessions)

Claude Desktop can copy a plugin, with its hooks, from a user's device to the SSH host where a remote session's Claude Code engine runs. These steps suit a host where no hook from any part of such a plugin may run. For that goal, the key belongs in the Claude Code managed settings on the host.

1. **Pick the key.** `allowManagedHooksOnly` and `disableAllHooks` stop the copied plugins' hooks and leave the plugins loaded with their MCP servers and skills. Both also stop hooks that users set up on the host, alert hooks included, and the hooks of plugins that users installed there. `disableAllHooks` additionally stops the hooks in that host's managed settings. `disableSideloadFlags` loads no plugin from the device.

2. **Skip the marketplace lists.** `strictKnownMarketplaces` and `blockedMarketplaces` on the host leave a copied plugin's hooks running. If you planned to use them for this, set `disableSideloadFlags` on the host instead.

3. **Protect your existing policy.** New managed settings can replace Claude Desktop's policy, including the sandbox, so follow the procedure for adding a key to Claude Code managed settings.

4. **Set the key to `true`.**

```json
{
  "allowManagedHooksOnly": true
}
```

5. **Deal with running sessions.** A change to `disableSideloadFlags` on a host affects only sessions that start afterward, and so does a change to `allowManagedHooksOnly` or `disableAllHooks` on a device. A running session can also keep the hooks of a plugin that was turned off or removed on the device. End the session's engine on the host to stop those hooks.

Don't count on a host-side key to keep the `hooks` directory from being copied. Only the device's settings are dependable for that.